Forecasting costs for newer Claude models looked like a second round of spending to the maintainer of a release-notes generator. He had just paid for two eval runs of his old model at low effort, to see how much effort mattered, and assumed that the forecast needed fresh runs.

It does not. Those old-model cells from the round-0 diagnostic (the profiling step before a model × effort cost search on the Claude API) serve twice. First, they measure effort sensitivity. Second, they provide a low-effort billing texture, meaning the token usage profile of the workload at that effort.

The cost-plausibility screen, which decides which model tiers belong in the search grid, uses that texture directly. For each candidate tier, he multiplies the tier's token prices by the low-effort texture to project its low-effort cell. The effort levels match, as the screen requires.